**My background job gets `invalid_grant` when refreshing a user's Claude sign-in. Should I back off and keep retrying?**

No, sign the person in again. When signing in with Claude (a Beta Service), `invalid_grant` on a refresh means that the refresh token has expired or is no longer valid.

A token can stop being valid because a refresh response replaced it: the old `refresh_token` stops working with no grace period. Retrying with the same `refresh_token` is for cases where you receive no response, a 429, or a 5xx. If the earlier request actually completed, that retry returns `invalid_grant`, and the person needs a new sign-in.